A team of 5 and a team of 5,000 are the two sizes that one Claude marketplace listing names to show who its plugin serves. At either size, the listing claims, a manager's people data and workflows come directly into Claude, where the manager can "Ask questions, get instant answers, and make decisions faster, securely." The plugin described this way is Deel, which links Claude to a user's Deel account.